**Q: After I use `/cd` to move a Claude Code session into another project, I still need to exit and `--resume` before that project's hooks and MCP servers load, correct?**

Not since version 2.1.246. That release of Claude Code (August 25, 2026) improved `/cd`, the command that moves a session to a different directory, so that the new directory's configuration takes effect right after the move instead of on `--resume`. The change covered project settings, hooks, skills, agents, and the MCP servers defined in `.mcp.json`.

One step remains for those servers: they still sit behind the usual approval prompt, so moving into the directory does not skip approval. Before 2.1.246, the configuration took effect on `--resume`, which is the behavior you remember.